Clearing failures caused by an unsupported leaf version in the beta Access Transparency transparency log requires no fresh start. Point a release that rebuilds the version at your existing saved progress, with the same organization and schedule, and the append-only check carries on from the previous run. Going backward is the hazard, because an older release reading progress written by a newer one flags all events still awaiting a checkpoint as failures. Duplicate the file before the newer release's first run if you might revert. The file in question is the one `axt-verify` takes through `--state`:

```bash
axt-verify --org 25f6429a-3293-49bf-afed-cb312911554b \
  --state /var/lib/axt-verify/25f6429a-3293-49bf-afed-cb312911554b.state \
  run
```